**Instructions that end with the session**

Some Claude Agent SDK instructions live in application code rather than in saved files. They apply for one session, get versioned along with the code that contains them, and reach a second application only if that code is copied. This describes both `systemPrompt` variants: the `claude_code` preset with `append`, and a fully custom string. For behavior that should persist as a file instead, use CLAUDE.md or an output style.